Filling in missing field values, or adding new AI-field definitions, is possible from Claude in any Ivo room the user has access to. Where an answer already exists it is passed over, and neither the contracts nor the existing field definitions get changed or removed. The Ivo plugin for Claude carries out these tasks through Ivo Assistant.